**Q: My MCP server has to stay on the user's machine because it edits local files, but I'd love for people to find it in the Claude directory. Any way to get both?**

Yes: include the local MCP server in a plugin, then submit the plugin. A plugin that contains your local server can be listed in the directory, and that is the way to distribute a local server there.

Submitting an MCP Bundle (`.mcpb`), the one-click package for Claude Desktop, won't work for this purpose. The directory no longer accepts MCPB submissions, and its desktop extension listings are deprecated. An `.mcpb` file is something users install on their own in Claude Desktop.